Claude Opus 5.6 can read thinking blocks produced by Claude Sonnet 5.6, Claude Fable 5.2, and Claude Mythos 5.2. Thinking blocks carry a model's reasoning in a conversation's history. Claude Opus 5.5 can't read blocks from those three models. When a conversation moves to Claude Opus 5.6 from any of the three, or from Claude Opus 5.5, it keeps its reasoning.